A developer of a podcast transcript editor on Claude Haiku 4.5 searches the request options for a switch that tells the model how full its working memory is. Finding none, he plans to paste a token counter into his system prompt.

He needs neither. Context awareness, the tracking of remaining context window on Claude Sonnet 4.5 and Claude Haiku 4.5, is automatic, with nothing to enable. The Claude API injects the tags itself. In the system prompt of every request it states the total window:

```xml
<budget:token_budget>200000</budget:token_budget>
```

After each tool call it adds an update like this one:

```xml
<system_warning>Token usage: 35000/200000; 165000 remaining</system_warning>
```

Developers never send these tags themselves, so his code should leave them out and make ordinary requests. Only these two models receive the tags, and Claude Sonnet 4.5 is retired on Anthropic-operated platforms.